An architecture firm still runs a local drawing-index tool that nobody has updated. It is a Model Context Protocol (MCP) server reached over stdio, and it is legacy: it implements revision `2025-11-25` or earlier and expects an `initialize` handshake. Wen, the firm's IT administrator, is choosing a new client and needs the tool to keep working.

A dual-era client fits, because it supports both legacy versions and modern ones (revision `2026-07-28` and later, which use per-request `_meta`). Over stdio it first probes with `server/discover`. The legacy server returns a non-modern error, or the probe times out. Either outcome makes the client fall back to `initialize`, and the connection works. A modern-only client would fail against this server. The dual-era client SHOULD cache the server's era for the lifetime of the server process.